**Q: After updating Claude Code, some of my scripted `claude -p` jobs exit 1 when auto mode couldn't vet something. Is that intended, and can I turn it off?**

It is intended. Claude Code 2.1.337 changed `claude -p` runs and SDK runs so that they end with `is_error: true` and exit code 1 when auto mode could not check an action. Auto mode is the mode in which a safety check reviews actions, and a run where it was unable to check one is now reported as an error.

You can opt out by setting an environment variable for the run:

```bash
export CLAUDE_CODE_DISABLE_UNCHECKED_ACTIONS_ERROR=1
```

Without that variable, expect both signals, the `is_error: true` value and the exit code of 1, whenever an action went unchecked.